Trust and resume is the confirmation that Claude Desktop asks for when you continue a conversation imported from Claude for Government Web. Imported conversations appear in the sidebar, and imported projects appear under Projects. To pick one of those conversations back up, send a message in it. The prompt comes the first time you do this in each imported conversation, so it is confirmed once per conversation.